`max_content_tokens` is a setting on the `web_fetch` tool in Claude Managed Agents, placed on the tool's `configs` entry in `agent_toolset_20260401`. It takes a positive integer and caps the amount of fetched text content that enters the agent's context. Only text is subject to the cap; binary content such as PDFs is not limited by it.

```json
{
  "type": "web_fetch",
  "name": "web_fetch",
  "enabled": true,
  "max_content_tokens": 50000
}
```